A clinical professor who wants to tune the skills of Claude for Law School Clinics for one practice area can write a guide that sets intake questions, review gates, cross-plugin checks and a pedagogy posture of assist, guide or teach. The command for this is `/build-guide`. It does not stand in for the clinic-wide setup, in which the professor supplies jurisdiction, practice areas, supervision style and a handbook/rules upload one time; that job belongs to `/cold-start-interview`.